**Q: I shortened my Claude agent's replies and tested against recorded conversations with fixed user messages. The scores look fine. Am I missing anything for a multi-turn product?**

You're missing the user's reaction. In a multi-turn agent on the Claude API, a shorter reply changes what the user sees, and that can change what happens next in the conversation. Fixed, prerecorded user messages stay the same whatever the agent says, so your test cannot show this effect. Measure the change on an eval whose user turns respond to the agent's actual replies. With that setup, any shift in how the conversation unfolds after a trimmed reply appears in the results, alongside the seconds you saved by writing fewer output tokens.